**When an MCP server's packages have different version numbers**

An npm package `@my-username/my-server` at `1.3.0` and a nuget package `MyUsername.MyServer` at `1.0.0` can belong to one Model Context Protocol (MCP) server. Each of those numbers stays in its own entry of the `packages` array. For publication to the MCP Registry, which is in preview, a single number describes the overall release, here `1.3.0`. That number goes in the server's top-level `version` field in `server.json`:

```json
"version": "1.3.0"
```